In Anthropic's customer-support plugin, the /kb-article skill (which drafts knowledge base articles) suggests subcategories for each branch of its category hierarchy. Getting Started contains Account setup, First-time configuration and Quick start guides. Features & How-tos gets one subcategory for every feature area, shown in the skill with placeholders such as [Feature area 1]. Integrations gets one subcategory for every integration, and the API reference sits there as well.